"Is the president more popular in our state than in the country as a whole, and how do people rate him on health care?" An editor at a regional newspaper puts both questions to a reporter who has a column to file.

The Economist - Graphs, a plugin for Claude that draws on The Economist's Trump tracker, covers both. Its marketplace listing says that information on President Trump's popularity is available at a national level and at a state level, so the reporter can ask for each and set them side by side. The listing also says that information is available on various issues, and it names the economy, health care and immigration among them. Health care is therefore one of the named topics, and the reporter could ask about the other two for the same column.